Some invisible and control characters can conceal text inside a shell command. A self-hosted Claude Managed Agents server guards against this: it refuses a `bash` call that contains them and shows no prompt. If an agent needs such characters, tell it to write them as escape sequences. Likely culprits include a pasted non-breaking space and Windows line endings. The denial happens under the `always_ask` permission policy.